Kenji maintains a large open-source library and has Claude Code hand off file searches and small lookups to helper agents. He wants those helpers to work at a lower effort level by default, and he would rather state that once than repeat it for every job.

`CLAUDE_CODE_SUBAGENT_EFFORT` sets the default effort level for Claude Code subagents and for workflow agents. It takes one of five values: `low`, `medium`, `high`, `xhigh`, or `max`. Kenji picks `low`:

```bash
export CLAUDE_CODE_SUBAGENT_EFFORT=low
claude
```

The variable has a limited reach. Forks, forked skills, and teammates in an agent team don't take their effort level from it. It also requires Claude Code v2.1.315 or later, so Kenji updates his older workstation before relying on it there.